# Worked example: activating the Cyber Verification Program for one workspace

Priya is an organization Admin in the Claude Console, and Anthropic has issued the Cyber Verification Program, one of its verification programs, to her organization. She wants it to cover a workspace named `security-research`.

She starts from how programs work in the Console: each is issued to the organization and applies to workspaces. Some programs need workspaces assigned to them, but the Cyber Verification Program applies automatically to any workspace that meets its requirements. Her job is therefore to make `security-research` qualify.

Under Organization settings > Programs she selects the program, and its page opens with a Workspaces table giving a status for every workspace. The row for `security-research` is marked with an issue, which means a requirement is still unmet. She hovers over the issue to see which one.

Next she opens the `security-research` workspace, selects "Manage," then "Programs," and checks the Qualifications panel. The Cyber Verification Program requires data retention to be turned on for the workspace, and in this workspace it is off.

The setting is on a different screen from the panel. Priya goes to Manage, then Privacy controls, and turns on data retention. After the change she selects "Rerun."

The Cyber Verification Program now shows Active for `security-research`. If a second workspace in the table had been marked with the same issue, she would have opened that workspace and followed the same sequence there: check Qualifications, turn on data retention under Privacy controls, and select "Rerun."